To estimate the cost of a broad AI vulnerability scanning program, an organization can do one service properly and use it as the basis. The suggested candidate is reachable from the internet and has few current owners, and the scan covers how it handles input and its auth logic. Two safeguards apply: keep the scanning agent isolated, and verify results so that only confirmed findings drive action. Anthropic gives this tip in its guidance "Preparing your security program for AI-accelerated offense."